The bash handler in Anthropic's Python orchestration mode example for the Claude API (`claude-opus-5-6`) is the application code that executes commands requested through the `bash_20250124` tool. It allows each command 60 seconds, joins stdout and stderr into one result, and cuts that result at 8000 characters so a runaway command can't flood the context window. Those limits restrict time and output only. The handler has no sandbox, and commands hold the launching process's permissions.

```python
BASH_TIMEOUT_SECONDS = 60
TOOL_RESULT_MAX_CHARS = 8000
```